An account executive remembers that a prospect's name contains "acme", and he wants only technology companies back, sorted alphabetically, ten at most. SOSL, Salesforce's search language, can express that in one statement. The salesforce-api skill in Anthropic's claude-tag-plugins repository gives the syntax as:

```
FIND {term} [IN searchGroup] [RETURNING objSpec[, ...]] [WITH ...] [LIMIT n]
```

The `searchGroup` says which fields to look in: `ALL FIELDS`, `NAME FIELDS`, `EMAIL FIELDS`, `PHONE FIELDS` or `SIDEBAR FIELDS`. Each `objSpec` names an object with its fields and can carry its own filter, ordering and limit, and several can be listed after `RETURNING`, separated by commas. His search becomes:

```
FIND {acme} IN NAME FIELDS RETURNING Account(Id, Name WHERE Industry='Tech' ORDER BY Name LIMIT 10)
```

He sends the statement as the `q` parameter of `GET /search` in the Salesforce REST API.